Some teams don't need Claude to gain a new ability; they need it to follow their own order of steps. Reviewing an NDA against set criteria is one case Anthropic cites, and drafting weekly updates from data pulled from various MCPs is another. In such workflows Claude can handle every individual piece, while the Agent Skill arranges the pieces to match the team's process. Anthropic's name for this category, one of two into which it says skills generally fall, is encoded preference skills.